**Q: Where does changing state go, like the current mode, if not in the system prompt? On the Claude API I've always rebuilt `system` per request.**

Rebuilding it defeats prompt caching. The top-level `system` sits at the front of the prefix, so interpolating a date, a mode, or a user name invalidates everything downstream. Keep it byte-identical and deliver dynamic context later in `messages`, because a message at turn 5 invalidates nothing before turn 5.

```json
"system": [{"type": "text", "text": "<stable core>", "cache_control": {"type": "ephemeral"}}],
"messages": [
  ...history,
  {"role": "user", "content": "..."},
  {"role": "system", "content": "Review mode is now on."}
]
```

That `role: "system"` entry works where mid-conversation system messages are supported, which depends on model and platform; Claude Opus 5.5 supports them and Claude Sonnet 5 does not. Elsewhere, put the context as text in a user message.